**Claude Platform on AWS compared with Amazon Bedrock**

Claude Platform on AWS and Amazon Bedrock are separate routes to the Messages API (beta Create a Message), and their example requests use different values. The service name below begins the hostname and also ends the AWS SigV4 signing string given to curl's `--aws-sigv4` option.

| | Claude Platform on AWS | Amazon Bedrock |
|---|---|---|
| Host and SigV4 service name | `aws-external-anthropic` | `bedrock-mantle` |
| Path | `/v1/messages` | `/anthropic/v1/messages` |
| Model ID | `claude-opus-5-5` | `anthropic.claude-opus-5-5` |